**Q: Chain 1 in Claude for Manufacturing: where are the sign-off points?**

Chain 1 has four gates, each a point where the chain stops and waits. The plugin's `approval-gates.md` places them at these steps:

| Gate | Subject | Step |
|---|---|---|
| 1 | Questions | 4 |
| 2 | Bid/no-bid | 5 |
| 3 | The design | 8 |
| 4 | Release | 11 |

The first two gates fall on consecutive steps, with questions at step 4 and the bid/no-bid decision at step 5. The design is confirmed at step 8, and release is the last gate, at step 11.